**Letting an agent adapt to a project's configuration**

Strict, standard and lenient are the three processing modes in an example of a Claude Code plugin agent that adjusts to project settings. Its instructions direct it to look for `.claude/my-plugin.local.md`. If the file is there, the agent parses the YAML frontmatter and follows `mode`, along with `enabled`, which says whether the plugin is active, and any additional configuration fields. The example agent is named `configured-agent` and appears in Anthropic's `plugin-settings` skill.